A freelance illustrator works long afternoons alone and wants different things in her ears at different hours: a short breathing exercise after lunch, background sound while she inks, and something reflective in the evening. She would rather describe what she wants than browse menus. Insight Timer, listed in the Claude marketplace, fits that habit. With Insight Timer in Claude, users can ask for guided meditations, breathwork, ambient soundscapes, or dharma talks, and then play them in Insight Timer. The work is divided in two. The request happens in conversation with Claude, which surfaces tracks, teachers, or talks from Insight Timer's library, and the listening happens in Insight Timer itself. She can ask Claude for breathwork at one o'clock, an ambient soundscape at three, and a dharma talk after dinner.